# Code review: encoding a zoomed crop for a Claude tool result

A Python zoom tool crops a region of a chart, magnifies it with Pillow and returns it to Claude as a tool result. The submitted encoder looked like this:

```python
def pil_to_base64(image):
    buffer = BytesIO()
    image.convert("RGB").save(buffer, format="PNG")
    return base64.standard_b64encode(buffer.getvalue()).decode("utf-8")
```

Compared with the zoom tool recipe in the Claude Cookbook, it needs these changes.

**Transparency.** A bare `.convert("RGB")` turns transparent backgrounds black, and web charts often have them. Composite non-RGB images onto white.

**Format.** Every tool result remains in the conversation. A few PNG crops of a detailed chart, each magnified to the model's full image budget, can push a request past the Claude API's 32 MB size limit, so zoomed crops should be JPEG.

**JPEG options.** Set `quality=92` and `subsampling=0`. Chroma subsampling at 4:2:0 halves color detail and can smear colored chart lines that are 1-2 px wide, whereas `subsampling=0` keeps full chroma resolution.

```python
import base64
from io import BytesIO
from PIL import Image as PILImage

def pil_to_base64(image: PILImage.Image, format: str = "PNG") -> str:
    if image.mode != "RGB":
        rgba = image.convert("RGBA")
        background = PILImage.new("RGB", rgba.size, "white")
        background.paste(rgba, mask=rgba.getchannel("A"))
        image = background
    buffer = BytesIO()
    image.save(
        buffer, format=format, **({"quality": 92, "subsampling": 0} if format == "JPEG" else {})
    )
    return base64.standard_b64encode(buffer.getvalue()).decode("utf-8")
```

**Result shape.** A successful zoom in the recipe returns two content blocks. First comes a text block that reports the zoomed coordinates, the size of the image Claude sees, the crop's size in the original and the magnified size. The image block follows, where `zoomed` is the magnified crop:

```python
{
    "type": "image",
    "source": {
        "type": "base64",
        "media_type": "image/jpeg",
        "data": pil_to_base64(zoomed, "JPEG"),
    },
}
```